# Two routes to a stable MCP tool list, compared

Remote MCP servers are free to change their tools whenever they like. The MCP connector (beta) in the Claude Messages API answers this with tool list recording and pinning, available under `mcp-client-2026-09-15` or `mcp-client-2026-11-21`. The aim is that a server's change doesn't alter what Claude receives in the middle of a conversation. Both routes start from the `mcp_tool_listing` block, the response block in which the API reports the tools a server returned.

| | Replay the recorded list | Pin the list yourself |
| --- | --- | --- |
| What you do | Send the assistant message back unchanged | Copy the block's `tools` into the `tools` field of that server's `mcp_toolset` |
| Where the list travels | In the conversation history | In the request's toolset |
| Header | The same MCP header on each later request | Either of the two headers above |
| Is the server asked for tools? | Not again | No |

**Replay** suits an application that stores assistant messages whole. It takes no extra request fields, only an unedited history and a consistent header.

**Pinning** suits an application that wants the list written out in the request. The toolset's tools are exactly the entries you supply, with `default_config` and `configs` applied on top, and the response carries no `mcp_tool_listing` block for that server.

A related need is changing the set of servers on purpose. Sending `inline-tools-2026-09-15` alongside one of the two MCP headers lets you add an MCP server after the conversation has begun.